**Q: If we connect Claude Tag to our Slack workspace, will it start talking in every channel?**

No. In Slack channels, Claude Tag responds only where it has been added and addressed, so a channel it hasn't been added to gets no replies from it.

Admin controls can tighten that boundary further. They cover who is allowed to invoke Claude, how it behaves in guest channels and Slack Connect channels, a version setting applied per scope, limiting Claude to channels you choose, delegating administration or a single channel's setup to someone else, and quieting or removing Claude. Most of these controls require the Owner role in your Claude organization. One-to-one direct messages with Claude are a separate surface from channels.